# Briefing: execution control in the clinical-trial-protocol-skill

**Subject.** The SKILL.md file of the clinical-trial-protocol-skill, part of the healthcare plugin in Anthropic's anthropics/healthcare repository, opens its instructions with rules for how Claude should run the protocol-writing workflow. It names the approach "SIMPLE START."

**The opening sequence.** Claude is told to display the welcome message first. Next it is to ask the user for a yes/no confirmation of readiness and to wait for the answer. It then goes straight into the Full Workflow Logic and runs the subskills sequentially.

**The subskills.** A subskill is an independent file in the `references/` directory that carries out one step. There are six:

```
00-initialize-intervention.md
01-research-protocols.md
02-protocol-foundation.md
03-protocol-intervention.md
04-protocol-operations.md
05-generate-document.md
```

The final file is responsible for NIH protocol generation.

**The loading rule.** Claude is instructed not to pre-read these files and to load each one on demand, at the moment its step executes. The stated reason is that reading all subskills up front wastes context and memory.

**Saved output and resumption.** The drafting steps write their sections to waypoints, which are files in the `waypoints/` directory. Step 2 writes sections 1-6 to `02_protocol_foundation.md`, Step 3 writes sections 7-8 to `03_protocol_intervention.md`, and Step 4 writes sections 9-12 to `04_protocol_operations.md`. Step 4 also joins the parts into the complete protocol, `02_protocol_draft.md`. When waypoints already exist, the workflow handles resuming from them automatically.